# Questions and answers: what Claude Code's retention sweep leaves behind

The retention sweep is the cleanup in which Claude Code deletes session data older than `cleanupPeriodDays`. Several kinds of data follow other rules.

**Will an old Cowork transcript be swept?**
Not by Claude Code, if it belongs to a closed local Cowork session; its age makes no difference. Claude Desktop is able to delete it, the HIPAA configuration being one case. An open session is different: Claude Code can delete transcripts that the session no longer uses, for example when `cleanupPeriodDays` from managed settings is in effect in that session.

**Is the file behind `/usage` deleted after the cutoff?**
No. The aggregated token and cost counts live in `~/.claude/stats-cache.json`, which remains until you delete it.

**What about the changelog that `/release-notes` shows?**
It's cached at `~/.claude/cache/changelog.md`. Claude Code refreshes it in the background, and the sweep doesn't remove it.

**When does `remote-settings.json` go away?**
Claude Code deletes it when you log out. This file in `~/.claude/` is a cached copy of your organization's server-managed settings, or `{}` if there are none, and it exists only when the session fetches them. Update checks happen at startup and once an hour during a session.

**Why are there two `policy-limits` files?**
`policy-limits.json` caches your organization's feature policy settings and refreshes automatically. Only some account types have it. The sidecar, `policy-limits.json.stamp.json`, records the account or API key that the cache belongs to. The sweep skips them, and Claude Code deletes both at logout.